**Q: Compound data in the Bio-Research plugin: what's the source?**

ChEMBL. It is the included server for the Chemical database category of the Bio-Research plugin, found in the `bio-research` folder of Anthropic's anthropics/knowledge-work-plugins repository. The plugin's README describes the tool in this category as a "Bioactive drug-like compound database" and names deepsense.ai as its provider. Plugin files don't depend on that one product, because they use the placeholder `~~chemical database` to mean whichever chemical database the user connects through an MCP server. Two other options are listed for the category in the plugin's CONNECTORS.md: PubChem and DrugBank. Neither of those is among the included servers.